**Q: I cloned claude-code-playground and assumed there'd be one setup step at the top level before I can try anything. Did I miss it?**

You didn't miss anything, because no such step exists. Nothing is installed or configured at the root of anthropics/claude-code-playground. Each entry is self-contained, so the way to use one is to open its folder, find its README and follow the section titled "Run it". For instance, to try a hook you would go to that hook's own folder under `claude-code/hooks/` and use the instructions in the README there. A second entry is handled separately, through its own "Run it" section.